Item B8 of Anthropic's binder-gauntlet skill covers format and manufacturability of designed binders. It checks which terminus is solvent-exposed and ≥ 15–20 Å from the interface for tag, Fc or albumin-binder attachment; the implied expression host (Cys-free with no glycosylation → E. coli); A280 measurability (Trp/Tyr present); and gene-synthesis complexity (GC%, repeats, homopolymers). On pharmacokinetics (PK), it notes that an unmodified protein < 30–50 kDa is renally filtered, with a half-life of minutes to hours, and that half-life comes from format (Fc, albumin binding, PEG/polypeptide fusion), not sequence. No "predicted PK" should be reported beyond this.